**Finout's Claude integration**

Finout is a FinOps company listed under Data and analytics in the Powered by Claude directory on claude.com. Its listing describes its FinOps work as turning complex, shared spend into reliable ownership, allocation, unit economics and planning. According to Finout, its Claude integration automatically ingests cost and usage data via Claude's Admin API. Teams get visibility across models, tokens, service tiers and workspaces, shown alongside their other cloud and SaaS spend in one unified view.